**Answering "how was this model tested?" for a museum audio guide**

The curator of a science museum asks the developer of its visitor question-and-answer kiosk a direct question: what safety testing did the model behind it go through, and what did its maker decide about releasing it? The kiosk runs on Claude Fable 5, and so far the developer has only a spec sheet with context size and prices.

The document that fits is the system card for Claude Fable 5 and Claude Mythos 5. Its subject is exactly those two things: the safety evaluations and the deployment decisions, for both models. The developer can send the curator https://www.anthropic.com/claude-fable-5-mythos-5-system-card and explain why a second name appears in it. Claude Mythos 5 is a separately offered model for defensive cybersecurity workflows, available only to organizations verified through Anthropic's verification programs. The kiosk's model, `claude-fable-5`, is covered in the same card.